An analytics startup sells a Claude-powered report builder to gym chains, each paying through its own Claude organization. An engineer proposes running the team's internal prompt experiments against a chain's account, since the code is already wired that way.

Linked billing, the Claude Platform OAuth beta behind this arrangement, has a rule for it: an operator bills a customer only for the Claude usage that the customer and their users cause in the operator's product. Reports requested by the chain's managers qualify. The startup's own experiments don't.

The product should tell customers what they'll be billed for before they link. Profile IDs also need checking on each request, because a request with `bill_to` set to `"user_profile"` that names another linked customer's profile bills that customer's organization without any error.